**My sandbox values file for self-hosted Claude Managed Agents is nearly done. Which `platform` values work with `runc`, and is anything else required?**

Three values qualify: `eks`, `aks`, and `generic`. The values file, `cma-values.yaml`, is one of three prerequisites for running sandboxes under `runc`, the standard container runtime.

The second is the cluster. It has to be outside Google Kubernetes Engine (GKE), and it must satisfy the requirements for other clusters in every respect except the sandboxed runtime. The third is dedicated nodes, which run sandboxes and no other workloads. Remember why the nodes stand apart: under `runc`, agents' commands share the node's kernel, and a kernel flaw can expose the node and all of its pods.